Why did `GET` disappear from an allow entry after `POST` was added? In the Claude Tag API, a beta limited to Claude Enterprise organizations, that happens when the update names only the new method, because a sent list overwrites the stored one. A domain entry that lets Claude reach a host keeps its three default methods only if they are repeated next to the addition. The fix is to pass the complete `methods` list in the `match` argument of the Python SDK's `update` call:

```python
client = anthropic.Anthropic()

client.beta.organization.claude_tag.bundles.domains.update(
    "apr_01Tk7mWb4XcQ9dF2yLs8Vn3e",
    bundle_id="capp_011CZkZjLP1cWxj5EtMmdgbq",
    match={"methods": ["GET", "HEAD", "OPTIONS", "POST"]},
)
```